Prompt caching on Claude Fable 5.1 and Claude Fable 5.2 was measured by Anthropic in three settings for sessions that contain pauses:

- the 5-minute cache on its own
- the 1-hour cache
- the 5-minute cache kept warm by keep-alive requests

A keep-alive request sends the unchanged prompt prefix again with `max_tokens: 0`. One went out every 4 minutes, and the interval was counted from the start of the previous request.